**Getting readable text in thinking blocks**

For reasoning to show up in a terminal, the thinking blocks in Claude's response need text inside them. Anthropic's inventory agent tutorial, written here for the Claude API's Python SDK, arranges this while calling `claude-opus-5-6` with a limit of 16000 for `max_tokens` and adaptive thinking. The piece responsible is the `display` key, set to `"summarized"`, in the arguments passed to `client.messages.create`:

```python
model="claude-opus-5-6",
max_tokens=16000,
thinking={"type": "adaptive", "display": "summarized"},
```